**Q: The PKCE verifier and challenge can both be anywhere from 43 to 128 characters, right?**

Only the verifier has that range. According to the Zoom plugin's guide to PKCE (Proof Key for Code Exchange), the `code_verifier`, the random string the app generates, should be 43 to 128 characters long. A `code_challenge` made with the S256 method, which is a SHA256 hash of the verifier, should be 43 characters long. The guide prints both lengths in JavaScript, where `generatePKCE()` is the function that produces the pair:

```javascript
const { code_verifier, code_challenge } = generatePKCE();

console.log('Verifier length:', code_verifier.length); // Should be 43-128
console.log('Challenge length:', code_challenge.length); // Should be 43 for S256
```